**Asana's endpoints for project sections**

`GET /projects/{project_gid}/sections` lists an Asana project's sections in board/list order, and `POST` on the same path creates one from `name` with optional `insert_before` or `insert_after`. `/sections/{section_gid}` answers `GET` for one record, `PUT` to rename and `DELETE` to remove. `POST /sections/{section_gid}/addTask` moves a task in, with body `task` and the same optional positioning fields. The asana-api skill in anthropics/claude-tag-plugins documents them.

```
GET  /projects/{project_gid}/sections
POST /projects/{project_gid}/sections
POST /sections/{section_gid}/addTask
```